"OSE-confirmed" is the label that the science reference of Anthropic's `k12-lesson-plan-creation` skill gives a teacher who appears to use the OpenSciEd (OSE) curriculum. Claude is told to look for signals anywhere in the conversation, not just the current prompt. Three kinds count: the explicit name ("OpenSciEd", "OSE"), OSE-specific terminology (anchoring phenomenon, driving question, consensus model, "figuring out"), or context that makes OSE use probable. When no such signal appears, the teacher is treated as "not OSE-confirmed".